**Reading the results of `claude plugin test`**

*My timing figures differ from the ones a colleague got on the same Claude Code mod. Is something wrong? What should the output contain?*

Different timings are expected, because they change from one run to the next. The lines that matter are the per-test results and the totals. `claude plugin test` prints each test's name with whether it passed, then the pass and fail counts, then a summary of tests and files. A passing run with one test looks like this:

```text
tests/first-mod.test.ts:
(pass) /tally reports the tool calls the mod has seen [22.87ms]

 1 pass
 0 fail
Ran 1 test across 1 file. [0.19s]
```

Compare the `(pass)` marker and the counts with your colleague's, and ignore the bracketed durations.